**`image_documents` and `prompt_template_str` in `from_defaults`**

`image_documents` and `prompt_template_str` carry the images and the prompt for a LlamaIndex `MultiModalLLMCompletionProgram`, which extracts structured output from images. In the Claude Cookbook LlamaIndex multi-modal notebook (Python, March 8, 2024), both are supplied at creation time through `from_defaults`. The finished program is then run with an empty call, `response = llm_program()`.

```python
image_documents = SimpleDirectoryReader(input_files=["ark_email_sample.png"]).load_data()

prompt_template_str = """\
Can you get the stock information in the image \
and return the answer? Pick just one fund.
Make sure the answer is a JSON format corresponding to a Pydantic schema. The Pydantic schema is given below.
"""

llm_program = MultiModalLLMCompletionProgram.from_defaults(
    output_cls=TickerList,
    image_documents=image_documents,
    prompt_template_str=prompt_template_str,
    multi_modal_llm=AnthropicMultiModal(max_tokens=300),
    verbose=True,
)
response = llm_program()
```